A chief operating officer wants AI to help with the processes his business depends on most, not only with side projects. Before proposing it, he would like to see how another company structured oversight so that the people responsible for approvals could agree.

Tushara Fernando's Code with Claude London session on Man Group, "Building signals that trade themselves," is aimed at that question. Its description promises, "Walk away with the governance model that lets compliance say yes to AI on your most load-bearing workflows." Load-bearing here refers to the work a firm relies on most heavily. The example is relevant because Man Group is a regulated investment firm, and the description says that AI-researched signals were running real capital there, supported by a governed skills framework and core data layer for Claude Code. He can watch the recording from the session's page on claude.com to see the model presented.